**I exported my OAuth token, but the `ant` CLI seems to ignore it**

*`ANTHROPIC_AUTH_TOKEN` holds an `org:admin` token, yet my Admin API calls for federation rules are still rejected. My shell profile also exports `ANTHROPIC_API_KEY`, if that matters.*

It matters. When `ANTHROPIC_API_KEY` and `ANTHROPIC_AUTH_TOKEN` are both set, the Anthropic SDK and the `ant` CLI use the API key. Your requests are authenticating with the key, and federation rules are an OAuth-only endpoint that rejects API keys.

Clear the key in the shell where you want the bearer token used:

```bash
unset ANTHROPIC_API_KEY
```

With only `ANTHROPIC_AUTH_TOKEN` set, the default SDK client and the CLI authenticate with the `org:admin` token.